**Is there a cap on `anyOf` and nullable fields in Claude structured outputs?**

*Lots of either/or fields in my schemas. Claude Haiku 5.5. Limit?*

Sixteen per request. On Claude Mythos Preview and models with a version number of 5.5 or lower, at most 16 parameters can have union types, summed across all strict schemas in that request. A union type is either `anyOf` or a type array, like this one:

```json
{ "type": ["string", "null"] }
```

A field that merely allows `null` this way takes a slot too. Unions are especially expensive because the Claude API compiles each schema into a grammar, and they make the compilation cost grow exponentially.